Last spring a toy manufacturer's developer connected Claude to the mold-inventory system with a setup token. A second factory cluster is coming, both clusters should use one certificate authority (CA), and a setup token doesn't allow that. The developer is hunting for a setting to flip on the live deployment.

For MCP tunnels in Claude Enterprise, the certificate option of a running install is changed another way: a second install replaces the first. This is the method for moving to a different one of the three options, which are a setup token, your own CA and your own server certificate.

The manufacturer therefore plans a replacement install of the tunnel stack on its own certificates. The developer creates the CA and an Owner (Owner or Primary Owner) adds it in claude.ai. The new stack needs a connect token but no setup token.